**A date parser crashes on some keys**

Dmitri's script switches off unused API keys and logs how old each one was and when it would have run out. It works for most keys, then crashes when his date parser receives an empty value.

The cause lies in the `BetaAPIKey` object that the Claude API's beta Disable API Key endpoint (`POST /v1/organizations/api_keys/{api_key_id}/disable`) returns. It has two timestamps. `created_at` is an RFC 3339 datetime string stating when the API key was created:

```json
"created_at": "2024-10-30T23:58:27.427722Z"
```

`expires_at` is an RFC 3339 datetime string in the same format stating when the key expires, but it is `null` if the key never expires. That `null` is what broke the script. Dmitri keeps parsing `created_at` directly, and he checks `expires_at` for `null` first, writing "never expires" to the log in that case.